**Q: Since `httpx2` is a fork, I assumed my existing `httpx` auth flow and event hooks would keep working with the Anthropic SDK 1.x. Wrong?**

Yes, leaving them as they are is a breaking case. On the `anthropic` Python SDK 1.x, any HTTP object that you pass to the SDK or receive from it has to come from `httpx2`. That includes auth flows, event hooks and custom transports, so change the imports in the modules that define them. Unrelated `httpx` use that never touches the SDK can stay.

Once your own code contains `import httpx2`, declare the package in your dependency manifest as `httpx2>=2.0`.

An application that prefers not to edit imports has one alternative, which is to call `httpx2.alias_httpx()` at the top of its entry point.